**Q: We're going from Red Team Access to Specialized Access in Anthropic's Cyber Verification Program. Everyone already has a company email login, so I assume the account rule is covered?**

Not necessarily. Specialized Access adds single sign-on. Approved Users, the people cleared to work under the grant, must sign in with identities on your own domain that are federated through your organization's single sign-on. Personal, webmail, and non-federated accounts are all prohibited at this level.

The account rule for Red Team Access requires accounts on your domain and bans personal and webmail accounts, but it does not list the single sign-on requirement. A company-domain login that is not federated through your single sign-on therefore does not satisfy Specialized Access.